**My Managed Agents listener only watches `agent.tool_use`. What am I missing?**

*I assumed every tool call came through under that one name.*

Two more event types. Claude Managed Agents (beta) emits a tool call as `agent.custom_tool_use`, `agent.tool_use`, or `agent.mcp_tool_use`, so a listener that matches a single name overlooks the others.

Any of the three can be the event that a session pauses on. There are two causes: the agent calls a custom tool, which is a tool that you run in your own system, or a permission policy requires your confirmation before a tool call proceeds. The session continues after you have resolved every blocking call, so one unanswered call of a type you ignore can leave it waiting.